Priya teaches evening web development classes and is building a small booking site in TypeScript with Convex. She keeps switching between her chat with Claude and a browser tab of documentation, and she wants the vendor's own advice available inside the conversation.

The Convex connector, listed in the Claude marketplace on claude.com, addresses this. It connects Claude to official Convex guidance for building full-stack JavaScript and TypeScript applications, so her TypeScript project falls within its scope. The connector supplies three kinds of help directly in Claude: setup instructions, integration guidance and scaling advice. Priya adds it from the Convex listing using the "Add to Claude" button. What she receives through it is instructions and reference material, which she then applies to the booking site herself.